Suppose a paper that a researcher considers a bridge between two camps shows up firmly inside one of them on Claude's literature map. That mismatch deserves attention. It may expose an error in the researcher's understanding, or it may show the researcher seeing something Claude missed, which can become material for the review. Such checking is needed because Claude's argument clusters are an interpretation of the debate to test, not a settled classification.